On mobile, a member of a Claude Enterprise organization can type search terms that might be logged outside the organization's customer-managed encryption key (CMEK). This happens with search boxes that look items up by name, because they place the typed text in the request URL. In the Claude mobile apps, the side menu's search panel belongs to that group.